An engineer at a greenhouse operator built two separate functions for Claude, one returning a sensor summary and one returning a camera photo, because she assumed each call could send back only one kind of thing.

One custom tool in the Claude Agent SDK can return both. The result's `content` array accepts five block types: `text`, `image`, `audio`, `resource`, and `resource_link`. A single response can mix them. Here `photo_base64` holds a JPEG that is already base64-encoded:

```python
return {
    "content": [
        {"type": "text", "text": "Bay 4: humidity 71%"},
        {"type": "image", "data": photo_base64, "mimeType": "image/jpeg"},
    ]
}
```

Audio depends on the language. The Python SDK drops audio blocks and logs a warning, while the TypeScript SDK saves them to disk and gives Claude a text block with the file path.